**We resell Claude access and bill each customer for the tokens their chat used. How should summarization requests show up in that total?**

Count them through `usage.iterations`. On-demand compaction (beta header `compact-2026-09-04`) lets your app send a request with the `compaction` parameter and get a summary back instead of a reply. That summarization call is billed and rate-limited like any other request, and it appears in `usage.iterations` as the `compaction` entry.

The top-level `input_tokens` and `output_tokens` on that response are both zero, since Claude generated no reply. A meter that reads only those two fields undercounts every customer whose chat was compacted. For a conversation's real consumption, sum across `usage.iterations`.